"First-pass triage at 100% coverage" is one of the ways Anthropic says AI can assist with response times in "Preparing your security program for AI-accelerated offense." A well-scoped triage agent can investigate every alert, where humans might look only at those above a given severity threshold. It produces a structured disposition that a human can accept, reject, or escalate. Anthropic says the mechanism is a minimal tool set (query, think, report), freedom for the model to choose its own investigation strategy, and measurement of the output against operational metrics.